**My users have very long chats and the history keeps growing. Must I write my own summarizer, or can the Claude API condense old turns for me?**

The Claude API has a beta feature for this called compaction. Once a request's input tokens reach the compaction trigger, which defaults to 150K, earlier context is summarized automatically on the server side. You don't need a separate summarization step in your application.

Compaction is available on Fable / Mythos 5/5.1/5.2, Opus 4.6+, and Sonnet 4.6+. You turn it on per request, which in the TypeScript SDK means `client.beta.messages.create` with `betas: ["compact-2026-01-12"]` and `context_management: { edits: [{ type: "compact_20260112" }] }`. The API returns a `compaction` block that you must pass back on later requests.